**I'm on a Claude subscription, and a turn in Claude Code sometimes died with a 429 even though I was nowhere near my usage limit. Was that ever addressed?**

It was, in Claude Code 2.1.199 on July 2, 2026. Some 429 responses are transient server rate-limit errors that have nothing to do with your own usage limit. That release began retrying them automatically with backoff, meaning that it waits between attempts, instead of failing the turn.

The change had two boundaries. It was described as applying to subscribers, and it covered only the 429s unrelated to your usage limit, so it was not a way around a limit that you have actually reached. Run `claude --version` to check that you have 2.1.199 or later.